An equipment installer has to send a price before she knows whether the ladder on site will get her crew to the roof. If it won't, her costs jump, and she dreads that phone call.

The "Assumptions" section in the proposal-builder skill, part of Anthropic's Small Business plugin, is meant for this. It lists the conditions that the price depends on, in customer-visible language, and pairs each with what happens if it turns out otherwise. Two lines from the skill's example:

```
This price assumes:
  - Roof access by the existing ladder. If a crane or lift is required, add USD 1,800.
  - Existing electrical service is adequate. If an upgrade is needed, quoted separately.
```

One consequence is an added charge and the other is a separate quote. The skill's reasoning is that naming the consequence converts a dispute into a pre-agreed change order.